# Questions before writing a Go MCP weather server

**Which Go release do I need?**
The Model Context Protocol (MCP) weather server tutorial for Go calls for version 1.25 or higher. Run `go version` to verify your installation, and get Go from https://go.dev/dl/ if you don't have it.

**What belongs at the top of `main.go`?**
The file is declared as `package main`. It imports eight standard packages, namely `cmp`, `context`, `encoding/json`, `fmt`, `io`, `log`, `net/http` and `strings`, plus the MCP Go SDK at `github.com/modelcontextprotocol/go-sdk/mcp`. Two constants follow, one for the base address of the National Weather Service API and one for the value of the `User-Agent` header:

```go
const (
	NWSAPIBase = "https://api.weather.gov"
	UserAgent  = "weather-app/1.0"
)
```

**Both `fmt` and `log` are imported. Which one should print log lines?**
That depends on the transport, the channel over which server and client talk. A STDIO-based server carries JSON-RPC messages on standard output (stdout), so its logs must go elsewhere. Write `log.Println("Processing request")`, which goes to stderr by default, and never `fmt.Println("Processing request")`.

**May I use a logging library?**
Yes. In a STDIO-based server, choose one that writes to stderr or to files.

**Does the same restriction hold for an HTTP-based server?**
It doesn't. When a Go MCP server is HTTP-based, standard output logging is fine, because what the process prints has no effect on its HTTP responses.